# Decision guide: which sample size path does the clinical-trial-protocol skill take?

In Step 4 of the clinical-trial-protocol skill (Anthropic's life-sciences repository), what Claude is told to ask the user before sizing a trial depends on the primary endpoint and the study design.

**First question: what kind of primary endpoint is it?**

- *Continuous* means a mean change or score change, such as "Mean change from baseline in systolic blood pressure". Claude is to ask the user to confirm or provide the expected effect size, which is the mean difference between groups, and the expected standard deviation. Suggestions for both come from similar trials found in the skill's Phase 1. The user also picks superiority or non-inferiority.
- *Binary* means a proportion, success rate or response rate. Here Claude is to ask for the expected proportion in the control group and in the treatment group, each written as a number from 0 to 1, so 60% is entered as 0.60. The choice between superiority and non-inferiority is requested as well.
- *Time-to-event* means survival or time to progression. The skill remarks that this type is not commonly used as a primary endpoint in Phase 2/3 but is possible. Its calculator may not support such endpoints, so Claude is told to use a pattern-based approach drawn from similar trials found in the skill's Phase 1 and to add a disclaimer.

**Second question: what is the design?**

Two axes apply. One separates a randomized controlled trial (RCT) from a single-arm study. The other separates superiority, which shows that the intervention is better than control, from non-inferiority, which shows that it is not worse than control. Superiority is the default. For a non-inferiority design the skill says not to run the calculator, because it has no option for a non-inferiority margin.